**`issuer`, `authorizationUrl` and `tokenUrl` in `bootstrapOidc`**

`issuer` is an HTTPS issuer with OIDC discovery, `authorizationUrl` is the HTTPS authorization endpoint, and `tokenUrl` is the HTTPS token endpoint. All three are string attributes of `bootstrapOidc`, the Claude Desktop key (since 1.10628.0) for OpenID Connect sign-in to a bootstrap server. Set `issuer`, or else set both URLs, which are used together when no issuer is set. This placeholder example takes the second route:

```json
{
  "clientId": "<client-id>",
  "authorizationUrl": "https://idp.example.com/authorize",
  "tokenUrl": "https://idp.example.com/token",
  "scopes": "<scopes>"
}
```